A visual scaffold is required in every social studies lesson from Anthropic's `k12-lesson-plan-creation` skill, and at least one must appear concretely on the student page. It can be the `source_card` excerpts themselves (reproduced primary-source text), a `fill_table` evidence organizer, or a timeline. Claude is told to register it in `shared` and pull it via `from_shared`, so the same scaffold appears in the lesson plan with the teacher-facing rationale beside it.